**Q: Sonnet 5.5, `between_tools`, effort `max`. 400 error. Why?**

Those two settings can't be combined. Claude Sonnet 5.5 takes `thinking: {"type": "between_tools"}`, the setting that skips up-front thinking, only when effort is `high` or lower. At `xhigh` or `max`, the Claude API rejects the request with a 400 error, which means up-front thinking can't be turned off at those two levels.

Decide which setting matters more for the workload. To keep the model from thinking up front, drop effort to `high`, `medium` or `low` and leave `between_tools` in place. To stay at `xhigh` or `max`, use adaptive thinking instead, and expect much longer thinking and replies at those levels.